**Q: My type has a couple dozen fields. I assumed an html-plan schema block should list them all so the reviewer sees the full picture. Is that the guidance?**

No, the html-plan skill asks for less. A `doc-schema` block, which shows a data shape as text in the project's own language, should show only the 5 to 10 members that matter. The rest are summarized in a trailing comment such as:

```
// … 14 more
```

Explanations follow a similar limit. The skill says notes are written as comments in the schema's own language and run one clause long, so a note on a TypeScript field is a short TypeScript comment and a note on a SQL column is a short SQL comment.